JPMorganChase's use of Claude had grown over the past year from software engineering to cyber defense to tools for financial advisors, Anthropic said on November 9, 2026. Anthropic added that what JPMorganChase asks of it is shaping what it builds for other regulated institutions. It described Claude working inside the controls of one of the world's largest financial institutions as what it is building toward.